**Limiting replay age and batch size when polling MCP events**

To keep old events out of a replay, an MCP client sets `maxAgeMs`, a limit in milliseconds: 300000 excludes anything older than five minutes. To bound how many events come back at once, it sets `maxEvents`. Both fields are optional and sit beside the event type `name`, its `arguments` and the `cursor` in the parameters of `events/poll`, the polling method that SEP-3415 (MCP Events extension, Final, created 2026-10-05) defines.

```jsonc
{
  "name": "email.received",
  "arguments": { "from": "*@anthropic.com", "redact_pii": true },
  "cursor": null, // start from now
  "maxAgeMs": 300000, // optional
  "maxEvents": 50, // optional
}
```